Saga — Project Tracker for AI Agents, a Claude marketplace plugin, has 31 focused tools with safety annotations, according to its listing. Grouped by name, some of them are:

- Tracker: `tracker_init`, `tracker_dashboard`
- Projects: `project_create`, `project_list`, `project_update`
- Epics: `epic_create`, `epic_list`, `epic_update`
- Tasks: `task_create`, `task_list`, `task_get`, `task_update`
- Subtasks: `subtask_create`, `subtask_update`, `subtask_delete`

These fifteen names are only part of the full set of 31.